**Q: I'm writing a thin wrapper class around Claude's batch feature in Python. Which SDK methods does it need to cover, from start to finish?**

Five methods under `client.messages.batches` in the Anthropic Python SDK span the life of a Message Batch, a group of Messages API requests processed asynchronously. `create(requests=...)` submits the batch. `retrieve(id)` fetches it again so that you can check `processing_status`. `results(id)` gives you the outputs to iterate over. `cancel(id)` cancels the batch, and `list()` enumerates your batches.

```python
batch = client.messages.batches.create(requests=requests)
batch = client.messages.batches.retrieve(batch.id)

# once processing_status == "ended"
for result in client.messages.batches.results(batch.id):
    print(result.custom_id, result.result.type)
```

The three methods that act on one existing batch (`retrieve`, `results` and `cancel`) take the batch ID, so have your wrapper store `batch.id` after `create()` returns.